Three hundred requests per minute is the allowance that every `GET` and validation request in Anthropic's Plugins API draws from together. It belongs to the organization where the key was created; a key lacking its own organization counts against the parent organization instead. A Claude Enterprise script that fetches many plugin `.zip` files therefore uses the same pool as other Plugins API reads, since Download Plugin Version Archive falls under this shared rate limit.